Renske maintains internal tooling at a logistics firm and is sketching a small script for her team. It has to push out new releases of an add-on the company owns, show the release history, look up a single release and fetch the files of an old one. She wants to know how many calls she must wrap.

The beta organization Plugins API on the Claude platform covers these jobs with four endpoints for Plugin versions, all under `/v1/organizations/plugins/{plugin_id}/versions`:

```
POST /v1/organizations/plugins/{plugin_id}/versions
GET  /v1/organizations/plugins/{plugin_id}/versions
GET  /v1/organizations/plugins/{plugin_id}/versions/{version}
GET  /v1/organizations/plugins/{plugin_id}/versions/{version}/content
```

In order, these are Create Plugin Version, List Plugin Versions, Get Plugin Version and Download Plugin Version Archive. The `POST` call uploads files for a new version of an organization-owned Plugin, and the three `GET` calls read what exists. Renske's script therefore needs one upload function and three read functions, each taking the Plugin's ID as `{plugin_id}`.